The event handlers in the Zoom plugin's webhook server example (Anthropic's knowledge-work-plugins repository) take their data from `payload.object`. For `meeting.started` they read `id`, `uuid`, `topic` and `start_time`. For `meeting.ended` they read `id`, `uuid`, `topic` and `duration`, which is in minutes. For `meeting.participant_joined` they read `participant` and its `user_name`.

```javascript
function handleMeetingEnded(payload) {
  const { id, uuid, topic, duration } = payload.object;
  console.log(`Meeting ended: ${topic} (Duration: ${duration}min)`);
}
```